Obscure errors, new or rapidly evolving frameworks, and features that depend on version-specific API references are the three situations where Anthropic said web access is particularly valuable to developers. What helps in those cases is current API documentation, technical articles, and other material on development tools and libraries. On May 7, 2025, alongside the launch of web search on the Anthropic API, Anthropic said that access was now available through web search in Claude Code.